**One launch, five kinds of handoff**

Before a trade show, Tomás, a marketing manager whose company uses the Claude Team plan, has made a pitch deck, a briefing doc, a budget sheet, a planning board and a short animation with Claude. The venue, the printer and the accountant each want a file they can open in their own software.

All five pieces are Claude artifacts, work built beside a conversation with its own page, and each exports in formats suited to its kind:

- A deck exports to PowerPoint or Google Slides.
- A doc exports to Word or Google Docs.
- A sheet exports to Excel or CSV.
- A whiteboard exports to PNG.
- An animation exports to MP4.

For each one, Tomás opens Share or the artifact's title menu and chooses Export. The accountant gets Excel, and the venue gets the MP4.